Allowlisting Claude Code's Jupyter tool doesn't remove the confirmation in VS Code. If a `PreToolUse` hook allows `mcp__ide__executeCode`, the tool that runs Python in the active notebook's kernel, Claude gains only the ability to propose a cell run. The decision to execute still belongs to the user, and it is made in a mechanism independent of hooks: the Quick Pick menu in VS Code, with its **Execute** and **Cancel** choices.